A public library's catalog assistant sends Claude search tool definitions, a system prompt about shelving rules and the patron's messages. The developer plans to mark the system prompt for reuse and assumes the tool definitions need separate handling, since her code builds them last.

Prompt caching on the Messages API stores a prefix with a fixed order: `tools` first, then `system`, then `messages`. The prefix runs up to and includes the block designated with `cache_control`.

With `cache_control` on a block in `system`, the cached prefix holds the search tools and the system content through that block, while the patron's messages fall after it. With `cache_control` on a block in `messages`, the prefix holds the tools, the whole system prompt and the messages through the marked block. In both arrangements the tool definitions are already covered.